Usage analytics, when it's on for an Enterprise Admin Console organization, lets administrators see records of Claude Code downloading the console settings. Claude Code downloads them at sign-in, at each start, and every hour while a session is open, and Anthropic records these downloads. Each record holds the developer's Claude account ID, the time, and the Claude Code version, and administrators see it next to the developer's name and email.